Indeed's listing in the Claude marketplace says that the integration streamlines the job search process. It does this, the listing states, by bringing Indeed's "extensive job database and company information directly into Claude conversations." Three uses are named for the integration: career exploration, job searching and employment research.